**Can I tail a Managed Agents session from my terminal, the way I'd follow a log file?**

The `ant` CLI can do that. A Claude Managed Agents session produces an event stream, and this command lets you watch those events live from the shell, with YAML output:

```sh
ant beta:sessions:events stream --session-id "$SID" --format yaml
```

Set `$SID` to the session's ID. Note that the command group is `beta:sessions:events`, whereas list, retrieve, archive and delete sit under `beta:sessions`. If you don't have the ID handy, list your sessions first:

```sh
ant beta:sessions list --transform '{id,title,status,created_at}' --format jsonl
```

For a browser view, each session also has a live trace page in the Anthropic Console.